A law firm or enterprise can have the Legal Builder Hub plugin's installer turn away every unlisted source, refusing even to fetch or analyze a community skill from one, as well as to install it. The README for this plugin in Anthropic's claude-for-legal repository recommends that setup for such deployments. It involves filling in three lists in `allowlist.yaml`, namely `registries`, `publishers`, and `connectors`, and setting `mode: restrictive` in the same file.